**One of our Safety Case Transcripts looks broken: the response is null, the model name is odd, and the user ID starts with `sesn_`. Is it corrupt?**

No, that is how a message from a Claude Managed Agents session appears. In Enterprise Frontier Safeguards (beta), a Transcript is the JSON copy of one message in a Safety Case, a set of messages that Anthropic asks you to investigate. For Managed Agents messages it has these traits:

- `request.metadata.user_id` contains the session's ID (`sesn_...`) in place of your own user ID.
- `request.model` is `claude-managed-agents`.
- `response` is `null`.

Leave `request.messages` unparsed for these Transcripts. It contains placeholder text, and the wording of that text can change, so code that depends on it can break.